A backend engineer at a recipe app is writing a shell function that takes a key's ID, such as `apikey_01BcDeFgHjKmNpQrStUvWxYz`, and prints what Anthropic knows about that key. He is unsure whether the ID belongs in a query string, a JSON body or the URL.

It belongs in the URL. The Admin API's Retrieve API Key endpoint is a GET request to `https://api.anthropic.com` at the path `/v1/organizations/api_keys/{api_key_id}`. The path parameter `api_key_id` is a string holding the ID of the API key to look up. With the ID in a variable, the call is:

```bash
curl https://api.anthropic.com/v1/organizations/api_keys/$API_KEY_ID \
    -H 'anthropic-version: 2026-10-21' \
    -H "Authorization: Bearer $ANTHROPIC_API_KEY"
```

The credential in `$ANTHROPIC_API_KEY` has to be an Admin API key, because this endpoint requires one. The response describes the key and never includes its secret value.